**What has to exist before a managed session can start?**

Starting a session in Claude Managed Agents (public beta) requires answers to two questions: which model, system prompt and tools will do the work, and in which container will it run. The first answer is captured in an object called the agent, and the second in an object called the environment. Both are required for every session. Serving thousands of shoppers doesn't mean creating thousands of each, since a single agent and a single environment can be created up front and shared by many customers' sessions.